A property management firm runs a tool server that lets a Claude-based assistant look up maintenance tickets. The server has no login of its own, since the developer assumed that the authenticated connection was enough. It also still offers several admin tools left over from testing.

With MCP tunnels on Claude Platform, which are in research preview, both habits should change. Every upstream MCP server, meaning a server that sits behind the tunnel, should require OAuth as the MCP authorization spec describes (https://modelcontextprotocol.io/specification/2025-11-25/basic/authorization). OAuth adds defense in depth on top of the tunnel's transport authentication. It also allows user-level authorization at the data layer, which is what the firm needs to authorize individual managers.

Scope matters as well: each server should expose only the tools and data that its purpose requires. For the ticket server, the leftover admin tools should go.